Hosted on Anthropic is the only hosting option for Claude Opus 5.6 on Microsoft Foundry. Foundry has a second option, Hosted on Azure, but Claude Opus 5.6 is not offered with it. Anyone setting up a Foundry deployment of Claude Opus 5.6 therefore has no hosting choice to make and must use Hosted on Anthropic.